**Briefing: Data Sources and Listing Details for Hermoso Ads Reporting**

*Listing details.* Hermoso Ads Reporting is a plugin for Claude from Hermoso AI. The Claude marketplace files it under three categories, Marketing, APIs and Websites, and shows its developer tier as Verified. A Verified plugin is one whose developer has had its identity verified by Anthropic.

*Advertising data.* The plugin reads how campaigns and ads are performing in ad accounts that belong to the user and have been connected. Nine platforms are covered: Meta, Google Ads, LinkedIn, TikTok, Microsoft Advertising, Reddit, Pinterest, X and ChatGPT Ads.

*Website data.* For traffic to the user's site, the plugin relies on Google Analytics 4 and Search Console. The component that reads the user's website analytics with Hermoso is called site-analytics, and it covers three things:

- Traffic and conversions come from Google Analytics 4, organized by source, by campaign and by landing page.
- Queries and pages come from Google Search Console.
- Search data comes from Keyword Planner.

A user who wants to know which landing pages bring conversions would therefore be looking at the Google Analytics 4 portion of site-analytics, while a question about search queries falls to its Google Search Console portion.